**`@claude approvals rerun` for removing a classifier-added reviewer**

The comment `@claude approvals rerun` is the last step in removing a reviewer whom a Claude Approvals classifier added through its `reviewers` tool but who can't approve. Before posting it, merge a change to the classifier's prompt so that it stops adding that person, and allow five minutes. Only then leave the comment on the affected pull request. Claude Approvals is in public beta for organizations on Team and Enterprise plans.

```text
@claude approvals rerun
```